**Q: I inherited an agent loop for Claude Fable 5.1 and nobody knows whether its middleware modifies old messages. How would I prove it one way or the other?**

You have two tests. The first lets the Claude API report the problem: run a session with `thinking.block_binding.prefix_mismatch_behavior` set to `"drop_block"` and log `input_transformations`. That setting needs the beta header `thinking-binding-controls-2026-08-01`, and it makes the API drop thinking blocks that fail the prefix check, the test that everything before a block is unchanged.

The second is a direct comparison. Capture the exact requests the harness sends over a few normal turns, then line up each consecutive pair. They should be the same up to the newly appended turns. A difference earlier than that, in the system prompt, tools, or messages, is an edit.